**Can a permission policy take a tool away from my agent?**

*I want my Managed Agents agent to have no access to one tool at all. Which policy blocks it permanently?*

None of them does. In Claude Managed Agents (beta), a permission policy controls when an enabled tool runs, and the tool stays part of the agent. The three types show this: `always_allow` runs calls without a check, `always_ask` holds each call for your approval, and `auto` lets the server allow, deny, or ask on each call. Under each type, a call can still end up running. To remove a tool from the agent entirely, disable that tool. Keep permission policies for tools that the agent should have available but whose calls you want to gate.